**Q: I've registered tools with `registerTool()` in the Express scaffold before. Am I right that the call carries over when I use the Cloudflare Workers scaffold from the `build-mcp-server` skill?**

Yes, that's correct. According to the Cloudflare Workers reference in Anthropic's mcp-server-dev plugin, `registerTool()` is the same API in both scaffolds, because the `McpServer` instance is identical. After bootstrapping from Cloudflare's `remote-mcp-authless` template, open `src/index.ts`, where the template has placed a calculator example, and replace that example with your own tools. On Workers the call is written as `this.server.registerTool()`, since the server is held as a property of your class. The runtime around it does differ: the Workers scaffold is not a place to deploy the Express scaffold itself.